**Shutting the Compliance API down across a whole tenant**

*Plan: flip the Compliance API off at our Claude Enterprise parent organization and in every org under it. One of them is a Claude Console org with Enterprise Frontier Safeguards. Will that plan work everywhere?*

Not for that one. A Claude Console organization with Enterprise Frontier Safeguards (EFS) can't turn off the Compliance API itself, because Safety Cases and Access Transparency depend on it. Going through the parent doesn't change this: when a parent organization turns the Compliance API off, it remains on for linked Claude Console organizations with EFS. On that organization's Compliance page in the Claude Console, the **Compliance API** toggle appears locked on. To discuss turning it off, contact your Anthropic account team or Anthropic support.